**A nightly clean-up run that never exits**

Every night a public library system starts a small Python process that picks up queued cataloguing sessions for its Claude Managed Agents agent, which runs in a self-hosted environment. The process is meant to finish when nothing is left, but it keeps waiting, so the developer added a timer that kills it at dawn.

The SDK's work poller makes the timer unnecessary. This helper polls the environment's work queue and hands your code each claimed session. It is `work.poller()` in Python, `new WorkPoller()` in TypeScript and `environments.NewWorkPoller()` in Go. Its `drain` option (Go: `Drain`) decides whether polling stops once the queue is empty or waits for new work. With draining on, the library's loop ends after the last queued item.

Managed Agents is in beta on the Claude API and Claude Platform on AWS, under the beta header `managed-agents-2026-04-01`.